**Command persistence in the Zoom Video SDK command channel**

The Zoom Video SDK command channel, used for custom messages between participants, does not persist the commands sent over it. As a result, anyone who joins late won't receive commands that went out earlier. The Zoom plugin's Windows example, in Anthropic's knowledge-work-plugins repository, states this as a note beside the channel's limits on rate, size and reliability.